**Testing retries without waiting in anthropic-sdk-ruby**

Retries in anthropic-sdk-ruby tests do not have to cost real waiting time. When a test may trigger a retry, its `setup` includes this line:

```ruby
Thread.current.thread_variable_set(:mock_sleep, [])
```

It works because, within the suite, `Kernel#sleep` and `Time.now` respect a pair of thread variables. The CLAUDE.md contributor guide names them `:mock_sleep` and `:time_now`.